Can the copy of the Enterprise Frontier Safeguards (EFS) CloudFormation template shown in Anthropic's documentation be deployed for a customer-held S3 bucket? It cannot: that copy is for review and has `o-xxxxxxxxxx` where Anthropic's AWS organization ID belongs, so the customer runs the file from the Claude Console instead. The ID matters because the ingest, read, maintenance, media-erasure and verify roles compare it with `aws:PrincipalOrgID`. Those roles also trust only AWS account `804820989669`, and within it only principals whose ARN matches `role/anthropic-storage-broker-*`.